**PayPal tech team: do they actually use Claude Code much?**

According to PayPal's customer case study on claude.com, yes. It reported that Claude Code was among the most-used AI tools on PayPal's technology team. The wording matters: the case study places Claude Code among the most-used tools, which is different from calling it the single most-used one. This sits within a broader rollout in which, per the same case study, more than 12,000 PayPal employees use Claude across product, technology, and sales.